**Why "Web researcher" counts as read-only**

"Web researcher", a `claude-haiku-5-5` worker in a Claude Managed Agents (beta) multiagent research team, gets its read-only nature from its tool configuration. Its `agent_toolset_20260401` starts disabled through `default_config`, and exactly five tools are then enabled: `read`, `glob`, `grep`, `web_fetch` and `web_search`. Every other tool in the toolset stays off. The Python SDK `tools` value is:

```python
tools=[{
    "type": "agent_toolset_20260401",
    "default_config": {"enabled": False, "permission_policy": {"type": "auto"}},
    "configs": [{"name": n, "enabled": True} for n in ("read", "glob", "grep", "web_fetch", "web_search")],
}]
```